Card sorting appears in the research methods table of the user-research skill, part of Anthropic's Design plugin in the knowledge-work-plugins repository. According to the skill, card sorting is best for information architecture decisions. The sample size it lists is 15-30 participants, and the time it gives for the study is 1 week.